**Q: I thought External Storage and the Google-managed data controls landed together in the Anthropic C# SDK. I'm on 13.13.0 and only see the first. Why?**

They shipped a day apart in two releases. Version 13.13.0 (2026-11-23) added External Storage to the Admin API beta, along with webhook events for external storage failure and recovery. External Storage arrived there as a beta feature.

Version 13.14.0 (2026-11-24) added the Google-managed data controls, both for Google Cloud projects and for user profiles. It also added support for compliance review cases, notices and items. Upgrading from 13.13.0 to 13.14.0 or later gets you the pieces you are missing.